**Q: Last I tried, `/logout` did nothing in a Claude Code background session. Safe to assume it's still harmless there?**

Don't assume that. It did once have no effect, but Claude Code 2.1.323 (November 12, 2026) changed `/logout` in a background session to work as it does in a terminal. Running it there does three things: it signs out every session on the computer, it deletes stored MCP logins and plugin secrets, and it ends the session. The reach goes well beyond the one background session, so expect your other sessions on that computer to be signed out too.